A program manager moved to a new computer using a zip file she exported from Claude Desktop (Claude for Government). Her chats are there, but her weekly scheduled task hasn't run and her connectors are gone.

Both results are expected after choosing **Import as my own**, the option for a file you made yourself. It brings your conversations, their files, and Claude's memory. Skills you saved, plugins you uploaded, and scheduled tasks come along too if your organization allows them, but they arrive turned off. The manager turns on the ones she wants, including the weekly task.

Some data stays behind on the old computer, such as sign-ins, connectors, and folders you added to a project or task.